Token savings in programmatic tool calling come from where tool results are delivered. In this Claude API feature, Claude writes code that calls your tools inside a code execution container (tool version `code_execution_20260120` or later). Each result you return is handed to that running code and is not loaded into Claude's context window. The code is free to filter rows or compute aggregates first. Once all code execution has completed, Claude receives the final output, and that output is what it reasons over as it continues the task.